**Before I trust a third-party apt repo I check the key. What fingerprint should Anthropic's Claude Desktop key have?**

It should be `31DDDE24DDFAB679F42D7BD2BAA929FF1A7ECACE`, and that should be the only fingerprint gpg prints. For the Claude desktop app on Linux (beta), do this check after downloading Anthropic's signing key and before registering the apt repository. With the key saved at `/usr/share/keyrings/claude-desktop-archive-keyring.asc`, run:

```bash
gpg --show-keys /usr/share/keyrings/claude-desktop-archive-keyring.asc
```

Seeing that single fingerprint confirms that the key downloaded and that it belongs to Anthropic. If gpg prints an error in place of the fingerprint, fix the cause and run the `gpg` command again before continuing.